A supervising partner has one hour to cite-check a gap analysis before it goes out. He needs to know which references came from a real lookup and which deserve suspicion.

Output from the policy-diff skill (regulatory-legal plugin, Anthropic's claude-for-legal repository) is designed to show this. The skill tells Claude to tag every regulatory citation, cross-reference and policy excerpt with its origin:

- `[<regulator or research tool>]` for items retrieved from a primary source, policy library or MCP
- `[web search — verify]` for items pulled from web search
- `[model knowledge — verify]` for items recalled from the model's training data
- `[user provided]` for items the user pasted in

Items tagged `verify` carry higher fabrication risk and should be checked first, so he starts there. Claude is told never to strip or collapse the tags in the output.